**Q: Can I re-enable the Claude Code advisor after January 5, 2027? What does it cost?**

For now, yes. According to Anthropic's changelog entry of December 21, 2026, Claude Code users can turn the experimental advisor back on with an environment variable after it turns off. The advisor supplies a second model's input, and the January 5, 2027 shutoff applies to use through Anthropic's own API and apps, except Claude Enterprise in AWS Marketplace. Anthropic qualified the option with the words "for now". While the advisor is on, advisor calls either count toward the plan's usage limits or are billed. Which applies depends on the user's plan and on the advisor model.